**Protecting a long cached conversation when effort needs to drop**

After many turns over a large codebase, a Claude API conversation has a cached prefix worth keeping. A change of effort is safe for that prefix if everything already sent stays the same. A level set by a newly appended `system` message meets that condition, while a new top-level effort value may invalidate the cache in whole or in part. That difference is why per-message effort, a beta on select models, is preferred for mid-conversation changes.